`ant auth print-credentials --access-token` acts on a time condition: if the access token stored by `ant auth login` has already expired, or will expire within 2 minutes, the command renews it and saves the replacement. Developers using the Anthropic Ruby SDK need it because the SDK doesn't renew that token. Redirect the output so that the token stays out of the terminal and logs:

```bash
ant auth print-credentials --access-token > /dev/null
```

A warning that renewal failed means you should sign in again with `ant auth login`.